A developer building a Message Batch can have the Claude API place a cache marker on a request's last cacheable block automatically. The setting goes at the top level of the request's `params`, the object holding its Messages API creation parameters, and it can be left out. In the beta `POST /v1/messages/batches` body, it is named `cache_control` and typed as `BetaCacheControlEphemeral` or null.